`--host-config-snapshot disk` is the default mode for the host config snapshot that the Claude Code self-hosted runner seeds sessions from (v2.1.271 or later). The runner copies the startup snapshot into a runner-owned directory under `--base-dir`, and at each session start it verifies every file against an in-memory digest. If any file in the copy has been modified, that session fails, and the runner refuses sessions until you restart it. Self-hosted environments, which run Claude Code cloud sessions on your hosts, are in public beta on Team and Enterprise plans.